**Following one case end to end in MongoDB Atlas**

To reconstruct what happened to one flagged payment, a developer running the Claude Cookbook fraud-review agent on Claude Managed Agents reads four places in MongoDB Atlas. `transactions` gives `lane` and `status`; `transaction_decisions` gives `decision`, `reviewed_by` and `confidence_score`; `audit_events`, ordered by `timestamp`, gives the history. Decision and audit reads filter on `{"$gte": run_start}`, the run's start time, so earlier runs are excluded. Those three lookups use `transaction_id`. The fourth, the receipt, takes a second hop through `mandate_id`, shown here in Python, where `coll` is `transactions` and `case` is the transaction ID:

```python
txn_mandate = coll.find_one({"transaction_id": case}, {"mandate_id": 1, "agent_pk": 1})
if txn_mandate and txn_mandate.get("mandate_id"):
    receipt = db["mandate_receipts"].find_one({"mandate_id": txn_mandate["mandate_id"]}, {"_id": 0})
```